Banking → account → Uncategorized is the place in Zoho Books where an owner codes uncategorised bank lines. The month-end-prep skill in Anthropic's Small Business plugin sends the owner there because the Zoho Books connector cannot list those lines. Claude is told to pass on what it can read, which is the count and the account it belongs to, and to say that the lines are to be categorised in Zoho Books before the close advances.